**Does Claude run my function once I've defined it as a tool?**

*I assumed that when I give the Claude API a tool, Claude executes it and just hands me the finished answer. Is that right?*

No. For a tool that you define, meaning a function you describe and expose to Claude, execution stays with your code. Claude only asks for the call. The exchange has three steps:

1. Claude requests a tool call.
2. Your code executes the function.
3. The result goes back to Claude, and Claude keeps going.

If you define a `get_weather` tool, for example, Claude can request it with a city as input, but the lookup happens in your application. These steps can repeat until Claude has what it needs to answer.